A large `MaxTokens` on a non-streaming Messages request carries a network risk in the Anthropic Go SDK. While the program waits for the response, the connection can sit idle, and some networks might drop idle connections after a period of time. The request can then fail or time out with no response from Anthropic at all. For requests expected to run longer, consider the streaming Messages API, which Go code reaches through `client.Messages.NewStreaming()`.